# Textbook Passage: What It Takes to Evaluate Claude as a Ticket Router

A classification prompt that reads well on the page may still route tickets poorly. With Claude, as Anthropic notes, it is difficult to judge a ticket routing prompt until it runs in a test production setting and goes through evaluations. Prompts often need rounds of testing and optimization first, and readiness is decided by comparing results with success criteria and thresholds that were set earlier.

An evaluation needs three ingredients. The first is a set of test cases, developed before the evaluation function is run, each pairing a ticket with its known category. The second is a choice of metrics. Anthropic's example uses two: accuracy and cost per classification. An application with other priorities might need to assess Claude along further axes. The third ingredient is a function that yields the raw values for those metrics.

Cost comes from token counts. In the Python SDK, the object returned by `client.messages.create()` exposes `usage`, which records the input and output tokens for that call, and the cost is calculated from those numbers.

```python
usage = message.usage
if message.stop_reason == "refusal":
    return "", "", False, usage
```

These lines also settle how a declined request affects both metrics. The four returned values are the summary, the intent (the predicted category), a correctness flag and the usage. For a refusal, the first two are empty and the flag is `False`, so accuracy drops by one case while the remaining tickets are still processed. Usage is returned because some refusals are billed, and a cost figure that skipped them could come out too low.